**Q: `mcp_server_name` in Claude Managed Agents: does that take the server's URL?**

No, it takes the server's `name`. Every MCP (Model Context Protocol) server you declare in the agent's `mcp_servers` array has a unique `name`, and the `mcp_toolset` entry in `tools` refers to the server by that string:

```json
{
  "mcp_servers": [
    { "type": "url", "name": "linear", "url": "https://mcp.linear.app/mcp" }
  ],
  "tools": [
    { "type": "mcp_toolset", "mcp_server_name": "linear" }
  ]
}
```

Here `"linear"` is what joins the toolset to the declaration. The URL belongs in the declaration's `url` field, which is the server's endpoint on the Streamable HTTP transport. All three fields of the declaration are required: `type` (the value `"url"`), `name` and `url`.